# Change notice: starting sessions with a workspace key

**Change.** In this example, an internal tool that starts Claude Managed Agents sessions (beta) stops using one engineer's personal key, scoped to a single workspace, and uses a workspace key instead. Reporting changes as a result.

## Before and after in the legacy usage report

The usage report of the legacy Usage and Cost API assigns a session to an account according to how the session began.

| Started by | Group by | What the value is |
| --- | --- | --- |
| Console, or a personal key scoped to a single workspace | `account_id` | The member who started the session |
| Workspace key, or a deployment | `service_account_id` | An Anthropic-managed service account, `svac_...` |

The tool moves from the first row to the second. For its new usage, `account_id` and `api_key_id` are both `null`, so queries that filter on the engineer's ID stop matching it.

## What dashboard owners should update

1. Group by `service_account_id` to find the tool's sessions in the legacy report.
2. Remove any step that resolves the `svac_...` ID through the Admin API. The service account endpoints there don't return it, and it isn't listed among the service accounts your organization creates. Anthropic creates one such account for each workspace in which sessions run.
3. On the Claude Console's Usage page, look for the ID in the **Account** filter. With **Group by** set to **API key**, the same usage is labeled **Managed Agents**.

## Finding who started a session

Open `platform.claude.com/sessions` and read the **Created by** column.